**`MDB_ATLAS_API_KEY` and `VOYAGE_API_KEY` in the Managed Agents MongoDB cookbook**

`MDB_ATLAS_API_KEY` and `VOYAGE_API_KEY` are alternative provider keys for `CMA_with_mongodb_atlas.ipynb`, the MongoDB Atlas cookbook for Claude Managed Agents in anthropics/claude-cookbooks. Setting one of them is optional. A provider key has a single effect, which is to enable the notebook's live-embedding and reranker paths. This differs from `MONGO_URI`, the Atlas SRV connection string, which the notebook requires along with `ANTHROPIC_API_KEY`.